**Evidence over enthusiasm in a skills library**

Growing a library of Claude skills "on the basis of evidence rather than enthusiasm" requires knowing which ones are in real use. One media agency that rolled out Claude Cowork to about 1,000 employees gets that evidence by checking which skills are actually used inside chains of thought. Anthropic's case study says the tool for this is the analytics API, and the agency is Brainlabs.